Home inspectors upload dozens of photos per house to a reporting app, which sends them to Claude for a written summary. Its developer wrote a splitter months ago that breaks anything over 32 MB into several requests and then stitches the partial summaries together, often with repeated findings.

The threshold in that splitter is out of date if the app calls Anthropic directly. On October 28, 2026, Anthropic raised the maximum request size from 32 MB to 128 MB on the first-party Claude API. The higher limit applied to two APIs: the Messages API, which generates the summary, and the Token Counting API, so a large request can also be counted before it is sent.

A 90 MB inspection now fits within the request size limit, while anything above 128 MB still needs splitting. The increase was announced for the first-party Claude API only.